Pay, hours, notice period, holidays, pension, and disciplinary/grievance procedures make up the written statement of particulars (ERA 1996 s.1) that a UK offer letter must contain. UK employees are not employed at-will and hold statutory protections from day 1, with automatic unfair dismissal for protected reasons available from day 1 and unfair dismissal protection arriving after 2 years of service. These are the UK rules as stated by the hiring-review skill in the employment-legal plugin of Anthropic's claude-for-legal repository.